**Q: I'm adding persistent memory to a code-review subagent in Claude Code and I see `user`, `project` and `local`. Which one should I pick if I have no strong opinion?**

Pick `project`, the recommended default scope. The `memory` field in a subagent's frontmatter gives it a directory that survives across conversations. With `project`, that directory is `.claude/agent-memory/<name-of-agent>/`, so the subagent's knowledge can be shared through version control.

```yaml
---
name: code-reviewer
description: Reviews code for quality and best practices
memory: project
---
```

Choose `user` when the learnings should apply across all your projects, and `local` when they are project-specific but shouldn't be checked in. Subagent memory is part of auto memory, so the field has no effect if auto memory is off through the `autoMemoryEnabled` setting or `CLAUDE_CODE_DISABLE_AUTO_MEMORY`.